A chat-ops bot at a fintech startup signs people out of Claude when they report a missing phone. It treats any error as final, posts "failed" and quits, whatever the status code.

For the Claude Enterprise Admin API request `POST /v1/organizations/users/{user_id}/sign_out`, which is in beta and signs a member out everywhere while keeping their membership, the bot should distinguish between outcomes:

- **200** is the result to reach.
- **503** calls for a retry. Send the request again until it returns 200.
- **400 with `cannot_sign_out_primary_owner`** is a different case, concerning who can't be signed out through this request. The retry rule is for 503, so this error needs its own branch.

With those branches, the bot loops on 503 and can report the 400 code to the person on call. The request needs a key with the `write:members` scope.